Hoping to fix a blocked connection, the developer of a parking-availability agent widens the host list on the stored key to a wildcard. The connection stays blocked, and the key is now less safe.

In Claude Managed Agents (beta), the `networking` setting on a vault's environment variable credential says where the real secret may be swapped in. It does not open a host. The environment has to allow the host as well, which in a `limited` environment means an entry in `allowed_hosts`.

The repair has two parts: add the parking API's host to the environment, and return the credential to `limited` networking with the exact hosts that the key is for. Responses reach the sandbox unredacted, so a host that returns the key exposes it. The credential's list should therefore avoid wildcards, shared-hosting domains, and hosts that echo request headers.